**Myths and corrections: linking AWS accounts for Claude user profiles**

User profiles let a business attribute Claude requests to its end customers. On Amazon Bedrock, several beliefs about the setup are mistaken.

**"Profiles are created inside Bedrock."** They are created in an Anthropic organization on the Claude API, unless you choose to create them on Claude Platform on AWS.

**"Bedrock needs one particular access type."** Both access types, `application` and `passthrough`, work on Amazon Bedrock. The same holds for Claude Models on Google Cloud (Google managed).

**"Once a profile exists, any AWS account can send its ID."** Linking comes first. Each AWS account that sends user profile IDs to Bedrock must be linked to the organization that creates the profiles.

**"All links start in the Verification Portal."** The portal is for accounts that need neither Enterprise Frontier Safeguards nor zero data retention (ZDR). For an account that needs either, always begin the link from AWS, and ask your Anthropic account team for the steps. After linking, let the account team know which accounts you linked.

**"ZDR can be sorted out after linking."** A business that offers ZDR to end customers should plan traffic separation with its account team before it links a single account or project.

**"A wrong link is easy to undo."** You can't unlink an account or project yourself, so settle on the organization beforehand.

**"Claude Code handles the whole setup."** Its `/claude-api user-profiles` subcommand adds user profiles to your code, with each ID in the location the platform requires. It links no accounts, projects or organizations.